Kwame can see the text `"status"` in the log of what Claude did during a plugin test, but the pattern he wrote to find it never matches.

He is using a `regex` grader in Claude Code's `claude plugin eval` (v2.1.269 or later), which passes when `pattern` is found in the grader's target. Three things cause this symptom:

* **Wrong target.** The default `target` is `last_message`, not the trace, so he must target `trace` explicitly.
* **JSON escaping.** The trace is JSON per line, so quotes appear as `\"`, and a pattern that includes quotes has to account for the backslash.
* **Regex syntax.** Patterns use JavaScript syntax. Inline `(?i)` isn't supported, so case-insensitivity goes in `flags`.

The first and third fixes look like this among the grader's options:

```yaml
target: trace
flags: i
```